A security stack that grows stronger with each decision is what Doppel says customers get from its design, according to the company's listing on Claude Marketplace. Doppel, which builds a platform for defending against social engineering such as phishing and impersonation, credits this to what it calls a self-healing architecture. The AI model powering that architecture is Claude.